**Q: Quick Java one: what element type does `BetaToolRunner.streaming()` give me in the Anthropic SDK, and is a bare `for` loop enough?**

Each element is a `StreamResponse<BetaRawMessageStreamEvent>`, and you get one per turn. Its events are read through `stream.stream()`. A bare loop leaves out a step, because every `StreamResponse` should be closed after use. Putting `try (stream) { ... }` inside the `for` loop does that for each turn.

```java
BetaToolRunner runner = client.beta()
    .messages()
    .toolRunner(MessageCreateParams.builder()
        .model(Model.CLAUDE_OPUS_5_6)
        .maxTokens(1024)
        .addUserMessage("What is 15 + 27?")
        .addTool(calculateSum)
        .build());

for (StreamResponse<BetaRawMessageStreamEvent> stream : runner.streaming()) {
    try (stream) {
        stream.stream().forEach(event -> IO.println("event: " + event));
    }
}
```

Here `client` comes from `AnthropicOkHttpClient.fromEnv()` and `calculateSum` is your tool. The tool runner, which runs that tool when Claude calls it, is a beta feature.